Customers of the packaging firm where Lucía manages receivables are paying later each quarter. Her team chases overdue invoices, matches incoming payments, reviews credit and argues over disputed bills, and the treasurer keeps asking why cash arrives so slowly.

BlackLine's Claude Marketplace listing covers this work under "Optimize invoice-to-cash operations." According to the listing, BlackLine streamlines four areas: collections, cash application, credit and risk management, and dispute resolution. The stated aims are to improve working capital, accelerate cash flow and reduce days sales outstanding, a measure of how long sales take to be collected.

Lucía's tasks line up with the four areas. Chasing invoices is collections, matching payments is cash application, credit reviews fall under credit and risk management, and contested bills are dispute resolution. The outcomes are BlackLine's stated goals for its platform, which is powered by Verity AI and Claude.